How a platform established a policy attestation that is already on record is shown by a `type` of `list`, `policy` or `unspecified`. Code that reads the attestation should fall back to `unspecified` whenever it meets a `type` it does not know, since new ones may be introduced. In the Claude API's beta User Profiles API, the API for registering the end customers a platform serves, this recorded attestation has the type name `BetaUserProfilePolicyAttestation`.